The new Projects feature for Claude entered beta on Team and Enterprise plans, according to an entry in Anthropic's Claude changelog dated November 30, 2026. Projects, in this new form, is where Claude runs related work as parallel threads. The changelog entry carries the headline "Projects is now in beta on Team and Enterprise" and is labeled Beta.